**Many mid-sized instruction files and Claude Code's startup warning**

A project can hold a lot of instructions without any single file being large: several mid-sized files and a few @-imports add up. To catch that pattern, Claude Code 2.1.281 (September 23, 2026) started counting instruction files together as well. The combined count fed a message that Claude Code shows at startup, the large CLAUDE.md notice, so these spread-out setups could trigger it too.